# Worked example: an authentication bug from plan to pull request

Priya uses the Claude Code extension in VS Code and wants to settle the approach to a bug before Claude touches any file. She could switch the permission mode to **Plan** and then send the task, but one line in the prompt box does both:

```text
/plan fix the auth bug
```

Claude's finished plan appears in the editor as a Markdown document. Priya disagrees with one step, so she adds an inline comment there and sends her feedback from the approval prompt in the chat panel. When she wants to see the plan again while still in plan mode, she types `/plan` in the prompt box and it reopens. Once she is satisfied, she accepts the plan from the approval prompt.

Later, working in **Manual** mode, she sees Claude ask permission to edit a text file, and a diff opens in the editor. Her habit is to save as she reads, but here she holds off. Saving the diff can accept the edit by accident, and closing it might reject the edit or discard adjustments she has made. She keeps the diff open and unsaved, reads it through, and clicks **Yes** in the chat panel to apply it. For a second proposal that she doesn't want, she clicks **No**.

A meeting interrupts her. Because the extension saves every conversation as a session, she can click **Session history** at the top of the chat panel afterward and pick the conversation to resume it. With her review complete, she asks Claude to commit the edits and open a pull request.